A customer writes to an electronics store saying that his headphones arrived broken and he wants his money back. The support agent has to find the purchase, confirm what was paid, return the amount and later check on the return.

If the store uses Cashfree, the Cashfree connector for Claude has tools named for each step. Its Claude marketplace listing includes eight tools for orders, payments and refunds:

- Orders: `create_order`, `get_order`, `get_order_extended`
- Payments: `get_payment_by_id`, `get_payments_for_an_order`, `get_payment_modes`
- Refunds: `create_refund`, `get_refund`

Judged by name, `get_order` and `get_payments_for_an_order` match the lookup, `create_refund` matches returning the money, and `get_refund` matches the follow-up. The listing says the connector lets users manage payments through natural conversation without jumping between tools or dashboards, so the agent describes the case to Claude in plain words once Claude is connected with Cashfree.